Anthropic's guide "Scaling agentic coding across your organization" made a claim about which adopters were doing best with agentic coding. Reflecting insights as of August 2025, it said the organizations seeing the most success were not the ones that moved fastest. They were the ones that built the strongest foundations.